A dashboard script at a brewery-management vendor reads the first page of Anthropic's usage numbers, divides two figures and announces how much Claude traffic went out without a customer label. The percentage looks suspicious.

The script is reading a usage report grouped by `user_profile_id`, the ID that ties a request to one end customer's user profile. This report comes from the Usage and Cost Analytics API, which is in beta, and it measures what Anthropic received on the Claude API and on Claude Models on Google Cloud (Anthropic managed).

The report has one row for each user profile with usage. One more row, with `user_profile_id` set to `null`, covers the usage that named no profile. The script must page through the whole report first. Only then does it compare the `null` row's `requests` with the total of `requests` across all rows.